Operations staff at a pet supply chain jump among five dashboards to check sales, edit product pages, count stock, set prices, and plan ads. A developer on the internal tools team wants one assistant that spans them all.

The merchant agent in the Claude for commerce blueprint is built for the people running a store. It reaches your analytics, catalog, inventory, pricing, and campaign systems through its own backend interface, separate from the interface used by the blueprint's customer-facing shopping agent. Its five skills cover:

- Performance insights
- Inventory and operations
- Catalog and listings
- Pricing and promotions
- Marketing campaigns

The developer forks the open-source repository at https://github.com/anthropics/commerce-agents and implements the merchant backend interface over the chain's five systems. Working versions of the merchant agent exist on the Messages API, the Claude Agent SDK, and Claude Managed Agents, all as reference code to adapt.